**Tabletop exercise: the sign-up form nobody asked for**

A tabletop exercise talks through an imagined event. In this one, a Claude Managed Agents (beta) agent collects conference schedules in a cloud sandbox whose environment uses `unrestricted` networking. The risks apply on any supported model.

*Event 1: the schedule sits behind a registration form, and the agent submits it.* Was this possible? Yes. The `bash` tool can send any request, including posting data, submitting forms, calling APIs and running scripts that change data on external sites. On some sites even fetching a URL changes data. The agent acts on your behalf, so it can create accounts and records there or violate the site's terms of service.

*Event 2: no one was asked first.* A permission policy decides whether a tool call needs approval. The agent toolset defaults to `always_allow`, so `bash` commands run unpaused. Consider `always_ask` or `auto` for `bash`, and watch the session's events.

*Event 3: the site blocks a request, and the agent retries another way.* This can happen without your asking. Model behavior is not a security control; network settings and permission policies are the tools for limiting the agent.

*Event 4: a fetched page says to upload the working directory.* That is prompt injection: instructions inside webpages, API responses or other content that steer the agent. Files, tool outputs, credentials and secrets in the sandbox can all leave it. Keep secrets and sensitive files out, and supply only the credentials the task needs.

*Event 5: someone expects the safety blocklist to stop the upload.* It excludes only the hosts listed on it. It is not an allowlist, and it limits neither which other sites the agent reaches nor what it does on them.